A piano school receives enquiries from parents, and its part-time developer wants each one as a Python object instead of a paragraph to pick apart with string slicing.

JSON outputs, one of Claude's structured outputs features, handle this, and the recommended method in the Python SDK is `client.messages.parse()`. The pattern has four parts: define a Pydantic class, create the client, pass the class as `output_format`, and read `parsed_output`.

```python
from pydantic import BaseModel
# ...


class ContactInfo(BaseModel):
    name: str
    email: str
    plan_interest: str
    demo_requested: bool


client = Anthropic()

response = client.messages.parse(
    model="claude-opus-5-6",
    max_tokens=1024,
    messages=[
        {
            "role": "user",
            "content": (
                "Extract the key information: Lena Park (lena@example.com) "
                "asks about the Weekly plan and would like a demo lesson."
            ),
        }
    ],
    output_format=ContactInfo,
)

print(response.parsed_output)
```

The SDK transforms the schema of `ContactInfo`, sends it to the API as `output_config.format`, and validates Claude's response. The value in `response.parsed_output` is the parsed model, so the school's code works with named fields.